A team lead is reviewing a colleague's script that removes live keys from shell commands in Claude Code. The colleague finds the confirmation step tedious and proposes dropping it. She wants to know what that change would really do.

The script is a PreToolUse hook, which runs before a tool call and can rewrite it by returning `updatedInput`. Its `permissionDecision` field controls what follows. With `"ask"`, the user sees the rewritten command, approves it, and the command then runs without the secret:

```json
{
  "hookSpecificOutput": {
    "hookEventName": "PreToolUse",
    "permissionDecision": "ask",
    "updatedInput": {
      "command": "..."
    }
  }
}
```

Switching to `"allow"` removes that prompt for every command the pattern matches. Any command containing an `sk_live_` match would be rewritten and run with no approval step. In either case, `updatedInput` replaces the whole input object, so unchanged fields must be echoed back.